A long-running operation calls for a way to follow its progress, and changes call for real-time updates. The Model Context Protocol (MCP) supports the first need with progress tracking and the second with notifications. Both belong to the data layer, the JSON-RPC 2.0 based protocol for client-server communication, where they come under the heading of utility features.